Before altering a production schema, a database-operations agent is supposed to verify last night's backup. Verification takes twenty minutes, so the developer runs it in the background and writes "do not migrate until verified" in the tool's first reply.

That sentence isn't a safeguard. With async tools on the Claude Messages API, answering `verify_backup` with a `tool_result` of `status: "running"` lets Claude keep working. On any model that supports the feature (Claude Opus 4.8 and newer, such as `claude-opus-5-6`), it can call a risky tool before an approval or a check has passed. Deploys and payments are typical cases, and a schema migration is the same kind of step.

The ordering must be enforced in the application's own code, without relying on Claude's reading of a tool result. The handler for `apply_migration` consults the application's record of the verification and refuses to run unless that record shows a pass.